Typing from memory, the developer of a fitness-coaching app adds a setting meant to make the Claude API reject requests whose history was altered. A code reviewer notices that the key name differs between two services and asks which spelling is right.

Preserved thinking has one documented name for this control: `block_binding.prefix_mismatch_behavior`, which sits under `thinking`. It governs what happens when a replayed `thinking` block fails the prefix check, meaning the conversation before the block has changed. Its values are `"error"`, which makes edits fail loudly, and `"drop_block"`, which drops the block and keeps the request succeeding.

Production code should write exactly that name, sent with the `thinking-binding-controls-2026-08-01` beta and alongside the other `thinking` settings:

```json
"thinking": {
  "block_binding": {"prefix_mismatch_behavior": "error"}
}
```

Both services should be corrected to this spelling.